**Q: New to this. While setting up my auth server for Claude Managed Agents grants, I keep seeing "issuer" used for what look like two different URLs. Which is which?**

There really are two. Accepting workload authorization grants (beta, short-lived JWTs that identify an agent in Claude Managed Agents) involves both of these:

- **Customer issuer:** an Anthropic URL that identifies a customer, meaning the organization that runs the agents. It starts with `https://identity.anthropic.com/issuers/`, and you compare the grant's `iss` claim against it.
- **Your server's issuer:** the URL that identifies your own OAuth authorization server. The grant's `aud` claim must equal it exactly.

In short, the first URL tells you whose agent is calling, and the second confirms that the grant was addressed to you.